Caching lengthy system instructions in a C# request to the Claude API depends on two details. First, the collection given to `System` is spelled `new List<TextBlockParam> { ... }`; the implicit conversion to `MessageCreateParamsSystem` accepts that concrete type and does not work for array literals. Second, the text block carries the prompt caching marker, a `CacheControlEphemeral` assigned to its `CacheControl` property.

```csharp
System = new List<TextBlockParam> {
    new() { Text = longSystemPrompt, CacheControl = new CacheControlEphemeral() },
},
```